**Q: What's `built_in` on `mcp_server` in my hook input?**

It marks an MCP server that belongs to the app that started the session. In the TypeScript Agent SDK, `mcp_server` is a `McpServerProvenance` object describing the server behind an `mcp__*` tool:

```typescript
type McpServerProvenance = {
  name: string;
  source: string;
  built_in?: true;
};
```

On hook inputs, `built_in: true` means that the Desktop app or the VS Code extension started the session and identifies that server as its own. The field's type is `true | undefined`, so it is either `true` or not set, and there is no `false` to test for. `built_in` requires Agent SDK v0.3.337 or later, which is newer than the v0.3.274 that `McpServerProvenance` itself requires.